A `claude_plugin_archive_accessed` entry contains IDs and no names. On the Compliance API Activity Feed it identifies the API key (as `api_actor`), the plugin and its marketplace, the version, and the member who owns the plugin. The entry can be recorded when a member-owned plugin's archive is downloaded through the Claude Enterprise Plugins API. Downloading the same archive again can add another entry, and a download may also leave none at all.